Budget planning has started at a software agency, and finance analyst Viktor needs two tables for the last two months of Claude use. One should show tokens and the other dollars, and both should be split into categories instead of given as one total.

The Claude API has a matching pair of organization analytics endpoints:

```
GET /v1/organizations/analytics/usage
GET /v1/organizations/analytics/cost
```

Get Token Usage By Dimension, at the `usage` path, returns token usage across a date range, broken out by dimension. Get Cost By Dimension, at the `cost` path, returns cost in USD across a date range, also broken out by dimension. A dimension here is the attribute by which the totals are divided. Since both work over a date range, they fit Viktor's two-month window. The similarly named `usage_report` and `cost_report` analytics paths are different endpoints, and those are marked [Legacy].